# Worked example: a gateway in front of Microsoft Foundry for Claude Desktop on 3P

An IT team runs its own gateway at `https://llm-gateway.example.com/foundry` in front of a Microsoft Foundry resource named `your-foundry-resource`. Its developers already give Claude Code that address as `ANTHROPIC_FOUNDRY_BASE_URL`. The team now wants Claude Desktop on 3P, which is Claude Desktop set up for a third-party inference provider, to use the same route.

The administrator sets these keys, along with one credential source:

| Key | Value |
| - | - |
| `inferenceProvider` | `foundry` |
| `inferenceFoundryResource` | `your-foundry-resource` |
| `inferenceFoundryBaseUrl` | `https://llm-gateway.example.com/foundry` |
| `inferenceModels` | a list of the team's Foundry deployment names |

**The base URL.** No conversion is needed, because `inferenceFoundryBaseUrl` takes the value that Claude Code takes in `ANTHROPIC_FOUNDRY_BASE_URL`. It is a full base URL, so the `/foundry` path stays in. The address replaces the default `https://RESOURCE.services.ai.azure.com/anthropic`. The key is a string, is shown as **Azure AI Foundry base URL**, and has been available since version 2.110.0.

**The resource name.** Setting a gateway does not make `inferenceFoundryResource` optional. The administrator keeps it and enters the name of the resource that sits behind the gateway.

**The model list.** `inferenceModels` is required in every Microsoft Foundry deployment, and it holds Foundry deployment names.

**The credential.** Requests to the gateway carry whatever the app would have sent to Foundry: the user's Entra ID token, the API key or the output of a credential helper script. For this reason the key should point only at a gateway or proxy that the organization runs itself, which is the case here.